The `financial-statements` skill from the finance plugin in Anthropic's knowledge-work-plugins repository closes its list of eight period-end adjustments with three entries. FX (foreign exchange) revaluation revalues foreign-currency-denominated monetary assets and liabilities at period-end rates. The tax provision records current and deferred income tax expense. Fair value adjustments mark to market investments, derivatives and other fair-value items.